A math tutoring app has two kinds of sessions. Quick homework checks stay short, and the developer cares most about input cost. Exam prep marathons run long, and there the worry is Claude's earlier reasoning filling the context window.

Thinking block clearing handles both. It is the `clear_thinking_20251015` strategy of context editing on the Claude API, in beta with the header `context-management-2025-06-27`, and it manages `thinking` blocks from earlier assistant turns. Blocks that stay in context leave the prompt cache intact, which allows cache hits and reduces input token costs. Blocks that are cleared free up room, but the cache is invalidated at the point of clearing.

The `keep` parameter chooses between cache performance and available context. In Python, the developer picks one edit per session type and places it in `context_management["edits"]`:

```python
favor_cache = {"type": "clear_thinking_20251015", "keep": "all"}
favor_space = {
    "type": "clear_thinking_20251015",
    "keep": {"type": "thinking_turns", "value": 2},
}
```